When the prospect-intake skill in Anthropic's Claude for Financial Advisors plugin looks for files in connected tools, it checks three kinds of system: the CRM (Redtail, Salesforce, Wealthbox), the firm's document store, and email. Claude is told to search them in parallel, so a system that comes back empty does not block reading the others. Having two CRMs connected is the one exception to parallel search. If no CRM, document store or email is connected, Claude is to say so plainly and fall back to upload.